**Q: Registering a tool from my Claude Code mod fails with an error about being named as a tool of one of the organization's servers. I didn't copy anyone's tool. What's clashing?**

The clash may be your plugin's name. When `$.tool.register` throws an error containing `would be named as a tool of one of the organization's servers`, Claude Code's built-in guard has refused the call. One cause is a plugin name that matches one of your organization's MCP server names or plugin names.

Rename the plugin first. Then update any hooks that match the tool's old full name. A name match is only one possible cause, so the error can persist after the rename. If it does, ask an administrator whether `managed-mcp.json` is readable and valid.